A custom message-sending tool is what to give Claude when people need exact text partway through a task, such as code. Claude calls the tool to send the message. Progress updates are the wrong option for this job on Claude Platform: they are short notes that supported models, such as `claude-opus-5-5`, write between tool calls about what they found and what comes next, suited to a status line. Their display setting, `thinking.display: "updates"`, is a Messages API beta (`thinking-display-updates-2026-08-18`).